**Q: What's the URL for adding a memory to a memory store on Amazon Bedrock?**

Send a `POST` request to `/anthropic/v1/memory_stores/{memory_store_id}/memories`. This is the Claude API's beta Create a Memory endpoint on Amazon Bedrock, and it adds a new memory inside an existing memory store. A memory is a text document saved at a path in that store.

The host is the regional Bedrock host, so the full URL looks like this:

```
https://bedrock.$AWS_REGION.amazonaws.com/anthropic/v1/memory_stores/$MEMORY_STORE_ID/memories
```

Replace `$AWS_REGION` with your AWS region and `$MEMORY_STORE_ID` with the ID of the store that should hold the memory. The route begins with `/anthropic/v1`, so keep that prefix when you build the URL. The request body supplies the new memory's `path` and `content`.